**Comparison: session-made tools at Datadog, without and with Temper**

Temper is a constrained framework that Datadog built for producing reusable tools. Sesh Nalla, VP of Engineering, explained how it was built in a recorded Code with Claude session in San Francisco, whose topic was how Datadog built a universal machine tool for Claude Code. The session's description sets two outcomes against each other.

*Without the framework*

- The tools came out of AI coding sessions.
- They served verification, debugging and orchestration.
- Although they were reusable tools, they sprawled into unmaintainable one-offs as the sessions became more ambitious.

*With Temper*

- The tools are produced by a framework that is constrained.
- They are described as secure and reusable.
- They compound across sessions and across teams instead of sprawling.

The word "reusable" appears on both sides of this contrast, so reusability alone is not the difference that the description draws. The difference lies in what happens to the tools over time. In the first case they ended up as one-offs that could not be maintained. In the second, according to the description, they are "secure, reusable tools that compound across sessions and teams." These characterizations of both the problem and Temper's results are the session description's claims about Datadog's experience.